**Q: A colleague told me prompt caching is only for regular Claude API calls and can't be combined with batches. All my batch requests share one long document. Am I out of luck?**

Your colleague is mistaken: the Message Batches API supports prompt caching, the feature that lets repeated prompt content be reused across requests. Build a single `system` list and mark the text block holding the document with `cache_control`:

```python
shared_system = [
    {"type": "text", "text": "You are a literary analyst."},
    {
        "type": "text",
        "text": large_document_text,
        "cache_control": {"type": "ephemeral"}
    }
]
```

Here the first block is a short instruction, and the second is the large document carrying `{"type": "ephemeral"}`. In the Anthropic Python SDK, give every request in the batch that same list by writing `system=shared_system` inside its `MessageCreateParamsNonStreaming(...)` parameters.